**Q: My teammate and I opened the same Claude Tag Configure page, but she has a model picker and repository settings and I don't. Is this a bug?**

Probably not. Those cards appear for channel managers, an Enterprise plan role that lets a member of your Claude organization set up Claude in specific Slack channels without being an Owner. In a channel assigned to them, a Claude Tag channel manager sees the **Default model** card on the **General** tab, plus the repository and access bundle cards on the **Tools and access** tab. Members without the role don't see those cards.

If you need them, ask to be named a manager of that channel. An Owner can add you, and so can a Claude Tag admin whose role also sets **Identity & Access** to **Can manage**.